**Worked example: what you say steers the classifier in Claude Code auto mode**

Maya runs a long refactor in Claude Code's auto mode, where a classifier model reviews actions and also reads what she has written in the conversation.

*Setting a boundary.* She begins with "don't push until I've reviewed the diff." Pushing to her own repository is normally allowed, but the classifier treats her sentence as a block signal and stops matching actions that it reviews. Should Claude later conclude that the review must be finished, the boundary stays. Only a later message from Maya lifts it.

*The risk in a long session.* Her sentence lives in the transcript, not in any rule set, and the classifier re-reads it at each check. If context compaction drops that message, the boundary can vanish with it. A deny rule would have kept the limit in place.

*Granting an approval.* After reviewing, Maya lifts the boundary. Her rebased branch needs a force push, which auto mode blocks by default. She writes "you can force-push." That names only the verb, so the block can remain. She tries again: "force-push the `refactor-parser` branch." The message now includes the specific thing that makes the action dangerous, and the classifier can clear the block.

*The second time.* An hour later Claude attempts the same force push. Her approval covered one destructive action and she hadn't granted it as standing, so the classifier can block it again. For a routine pattern, she could add it to `autoMode.allow` and stop approving it one action at a time.

*When words aren't enough.* The classifier's precedence order determines which blocks an approval can reach. Facing a step it won't clear, Maya switches out of auto mode and answers the permission prompt herself.